# Troubleshooting the EFS storage stack on AWS

These entries cover the CloudFormation stack that creates an S3 bucket, a KMS key and IAM roles for Enterprise Frontier Safeguards (EFS) on Claude Platform. `RoleDigest` is the 20-character parameter that makes the stack's role names its own.

**The deploy stops with an error about `Fn::Select`.** The stack name is not `anthropic-storage-<RoleDigest value>`. The failed run changed nothing. Put the correct digest in both the stack name and the `RoleDigest` parameter. If a stack was already created with a wrong digest and **Test setup** in the Claude Console has not yet passed, delete the stack and its unused bucket and deploy again.

**One of your own roles is refused by the bucket.** Look at the role's name. The bucket policy denies each IAM role whose name begins with `anthropic-efs-`, apart from roles in the same AWS account that have no path and begin with `anthropic-efs-<RoleDigest value>-`. Keep `anthropic-efs-` out of the name and path of any role of yours that needs the bucket, including the one that deploys the template.

**Anthropic cannot use the roles.** Check `OrganizationId`. It takes the Anthropic organization ID, and an AWS Organizations ID is the wrong value. Every assume-role call must carry an external ID built from this parameter.

**A check fails after someone adjusted the bucket.** A missing required lifecycle rule or an added expiry rule fails **Test setup** or a later check. Apart from setting `ReviewExpiryDays`, do not edit the bucket configuration, either policy on the bucket or key, the roles or their policies.

**You notice refused calls or short-lived objects.** The checks try the roles, and some tries are intended to be refused. They also write, read and delete a small object under `verify/` or `safeguards-data/verify/`, and the transcripts check writes and deletes one under `transcripts/test-setup/`.